A community radio station already runs an MCP server in front of its music catalogue. The volunteer building a playlist assistant on Claude Managed Agents assumes everything about that server belongs in one place, and stalls on finding two fields that both mention MCP.

Both belong to the agent object, the saved configuration created at `POST /v1/agents`, and they hold different things. `mcp_servers` is the array of MCP server connections, so the catalogue server's connection goes there. `tools` is the array that holds toolsets and tools: the MCP toolset is an entry in it, alongside the agent toolset and any custom tools.

For the station, that means one entry in `mcp_servers` for the connection and an MCP toolset entry in `tools`. A custom tool for the broadcast schedule would join that same `tools` array. Both arrays are optional top-level fields.